**Getting law firm review results as Excel and Word from Claude Cowork**

A legal team reviewing an outside law firm with Claude Cowork ends up with two outputs: a table of budget variances by matter and a set of talking points for the partner conversation. To receive the first in Excel and the second in Word, ready to use in that meeting, the team adds the Microsoft 365 connector.